Producing more than 128,000 output tokens from Claude Sonnet 5.6 in a batch means splitting the work across multiple requests, each with `max_tokens` no higher than 128,000. A request that asks for more is marked `errored`, although the batch itself is still created. Code migrating from Claude Sonnet 5.5, Claude Sonnet 5, Claude Sonnet 4.6 or Claude Haiku 5.5 can't rely on extended batch output here: the `output-300k-2026-03-24` beta header leaves the Claude Sonnet 5.6 limit unchanged.